BrowseComp is a benchmark that tests whether an agent can navigate many websites to find one specific piece of information that is deliberately hard to find online. Anthropic used it to measure dynamic filtering, the feature in which Claude filters search results with code before they enter context. In the evaluation published on February 17, 2026, dynamic filtering raised accuracy from 33.3% to 46.6% for Claude Sonnet 4.6 and from 45.3% to 61.6% for Claude Opus 4.6.